An Android developer integrating the Zoom Meeting SDK may hit one of four situations: a join that fails right after a successful init, code that runs in the sample yet breaks in their own app, instability in a custom UI, or breakage from version drift. All four are covered, three checks apiece, on a page titled "Android Common Issues." That page belongs to the meeting-sdk skill inside the Zoom plugin for Claude, a partner-built plugin published in the anthropics/knowledge-work-plugins repository on GitHub.